**I assumed matter workspaces in the employment-legal plugin are on from the moment you install it, and you opt out if you don't want them. Is that right?**

It works the other way round. In the employment-legal plugin of Anthropic's claude-for-legal repository, matter workspaces, which keep one client engagement's context separate from the others, are off by default. In-house users stay at practice level only and never see them. There are two ways to turn them on. Private-practice users get them enabled at cold-start, the first-run interview started with `/employment-legal:cold-start-interview`. Alternatively, you can edit the `## Matter workspaces` section of the practice-level CLAUDE.md, the practice profile stored at `~/.claude/plugins/config/claude-for-legal/employment-legal/CLAUDE.md`.